The datapack-builder skill in Anthropic's investment-banking plugin (financial-services GitHub repository) specifies how healthcare and services metrics display in a data pack, the standardized Excel workbook that it produces. Locations and visits are formatted as plain numbers. Revenue per visit is formatted as currency. Rates, including payor mix and same-store growth, are formatted as percentages. Its format note reads: "Locations/visits are numbers, revenue per visit is currency, rates are %".